**Telling what state a Managed Agents session is in**

An interface that tracks a Managed Agents session reads its state from events on the Claude API's beta session stream. An agent at work is reported by `session.status_running`, and an agent that has paused for user input by `session.status_idle`. Recovery from an error state, with the session scheduled to execute again, appears as `session.status_rescheduled`. The end of the session appears as `session.status_terminated`, which covers both completion and error. A problem during execution has an event type of its own, `BetaManagedAgentsSessionErrorEvent`.